**Concrete example of the Zoom plugin's MCP-then-REST flow?**

The `zoom-mcp` skill in the Zoom plugin (Anthropic's knowledge-work-plugins repository) shows three steps:

```text
1. search_meetings
   q: "client onboarding"
   from: "2026-03-01"
   to: "2026-03-06"

2. get_meeting_assets
   meetingId: "MEETING_ID_OR_UUID"

3. If the user then wants to reschedule or delete the meeting,
   route to zoom-rest-api and perform the CRUD operation there.
```

Steps one and two use Zoom MCP (Model Context Protocol) tools. `search_meetings` takes a query `q` plus `from` and `to` dates, written in YYYY-MM-DD form. `get_meeting_assets` takes a `meetingId`, which can be a meeting ID or a UUID. Step three applies only when the user wants to reschedule or delete the meeting. Claude then switches to `zoom-rest-api`, the plugin's REST API skill, for that CRUD (create, read, update, delete) operation.